`GET /v1/sessions/{session_id}/threads` lists the threads of a Claude Managed Agents (beta) session. It helps when the event delta previews you expected (`event_start` and `event_delta`, which show response text as it is generated) are missing from a stream. Since a connection previews only the thread it reads, the list is the way to find which thread ran the turn. The Python SDK call follows. Child threads have a non-null `parent_thread_id`, and the primary thread's is null.

```python
for thread in client.beta.sessions.threads.list(session.id):
    print(thread.id, thread.parent_thread_id)
```